**Caching a system prompt with the Claude Python SDK**

The `system` parameter of `client.messages.create` holds the system prompt, the instructions sent before the messages. To apply prompt caching, write it as a list of text blocks and add `cache_control` to the last block to cache. Here `POLICY` is a store's full returns policy:

```python
response = client.messages.create(
    model="claude-opus-5-5",
    max_tokens=4096,
    system=[
        {"type": "text", "text": "You answer questions about returns."},
        {
            "type": "text",
            "text": POLICY,
            "cache_control": {"type": "ephemeral"},
        },
    ],
    messages=[
        {"role": "user", "content": "Can I return opened headphones?"}
    ],
)
```

The question changes with each request, so it goes in `messages`, after the marker.